A clinic intake app converts visit notes into JSON. To tighten the results, a developer considers building the schema per request, with an `enum` that lists the patients' names for that day.

Structured outputs on the Claude API, which make Claude's responses follow a schema, are HIPAA eligible, but that design breaks a condition: protected health information (PHI) must not be included in JSON schema definitions. The rule covers property names, `enum` values, `const` values, and `pattern` regular expressions.

The reason lies in how schemas are handled. The API compiles them into grammars and caches those apart from message content, and the cached schemas don't get the PHI protections that prompts and responses get.

The developer should use a generic string property such as `patient_name` in `output_config.format` and put the notes in the prompt. PHI then appears only in message content, where HIPAA safeguards protect it.